Adaeze, a sysadmin at a school district, stopped her proxy as a test and watched a Claude Code session fail to start. Now she is scrolling through a long runner log by hand to confirm that the missing proxy was the reason.

With Claude Code's self-hosted Agent Proxy (public beta), the phrase to find is `the self-hosted agent proxy at`. On the runner's VM, one command searches the last five minutes of the log:

```bash
sudo journalctl -u claude-runner --since '5 minutes ago' | grep 'the self-hosted agent proxy at'
```

A match, together with a session that didn't start, means the stopped-proxy check passes; the phrase can also appear in the session's error. Adaeze then starts the proxy again. She ran the test only while no other runner used the proxy, since an outage can interrupt running sessions.